**Is the "Exploring AI's Impact on Your Curriculum" exercise just a list of what AI takes away from my field?**

No, it also covers what people contribute and what students need next. In this exercise from Claude Academy's course on teaching AI Fluency, you use your conversation with Claude to address three further topics:

- **Human skills:** which ones become even more crucial as AI handles routine work.
- **Collaboration:** where humans and AI working together could add the most value in your field.
- **New competencies:** what students need in order to work effectively with AI in your discipline.

These come alongside the discussion of which routine tasks are being automated, within the same conversation.